# True or false: five claims about Claude Enterprise MCP tunnel connect tokens

The tunnel client, part of the tunnel stack you run for an MCP tunnel, reads a credential called the connect token. Test each claim below.

**"An expired token matters only at the next restart."** False. The client reads the token at startup, but it also disconnects soon after the token expires. Write down the expiry date whenever you receive a new token.

**"Anyone who runs an install can create a token."** False. An Owner or Primary Owner does it in claude.ai, by opening the tunnel from **Organization settings > Tunnels** (https://claude.ai/admin-settings/tunnels) and using **Connect tokens**. No two tokens share a name, so the Owner adds the date. The value appears once and travels to you through your secrets manager.

**"The old token should be revoked as soon as the new one exists."** False. An install disconnects when its token is revoked, so the Owner waits until every install has moved.

**"A leaked token follows a different procedure."** True. Use the leaked-credential response instead of routine replacement, even on a research preview tunnel. Separately, if you already have a research preview tunnel, read the guidance on upgrading from research preview before you replace its token. Its page has a **Beta** badge or **Beta token**, or lacks the **Connect tokens** section.

**"Argo CD installs have no procedure."** False. There are three procedures: Helm with a Secret that you create, Helm with a secrets tool that writes the Secret, and Docker Compose. Argo CD and `kubectl apply` installs, Kustomize among them, take the Helm instructions wherever their tool has none of its own.